One true-or-false flag called "finished" is all a brewery's label-ordering agent keeps for the artwork archives it pulls from a print shop's site. The flag can't separate a slow transfer from a dead one, or say which of two archives it means.

Claude's browser use tool (`browser_toolset_20260801`) models this as three event types, reported in the `state_changes` array of the `browser_state` block your application returns. A download is asynchronous and may outlive the call that began it, so the events can land on different results:

- `download_started` goes on the call during which the download began.
- `download_completed` goes on whichever later call is running when it finishes.
- `download_failed` covers both failures and cancellations.

Every type carries `url` and `download_id`. You choose the ID, such as `"dl-1"` for one archive and `"dl-2"` for the other, and reuse it on each event of that download.